# How to resend a stored conversation to the Claude API without a rejection

An application that saves chat history and sends it back on each turn can be refused for the size of that history or for its structure. These steps cover both.

**1. Inspect `assistant` messages.** On API version `2026-10-21`, a `document` block placed directly in an `assistant` message makes the request fail with a 400.

**2. Inspect `user` messages.** The same version refuses a `user` message that holds a `text` block with non-empty `citations`. Look for this wherever your code copies blocks from one turn into another.

This Python check flags both faults before sending:

```python
def faults_for_2026_10_21(messages):
    for i, m in enumerate(messages):
        if isinstance(m["content"], str):
            continue
        for block in m["content"]:
            if m["role"] == "assistant" and block["type"] == "document":
                yield i, "document block in assistant message"
            if (m["role"] == "user" and block["type"] == "text"
                    and block.get("citations")):
                yield i, "citations in user message"
```

**3. Tell the two size errors apart.** A 413 `request_too_large` means that the request body passed the maximum size or that image data is too large. A 400 `invalid_request_error` saying `prompt is too long` means that the input exceeded the model's context window. Because the structural faults above are also 400s, read the message before deciding which problem you have.

**4. Shrink the input after a 413.** Truncate the conversation history, compress or resize images, or split large documents into chunks. Neither a 413 nor a 400 is retryable, so send a changed request.